An engineer adding Claude to a C# warehouse scheduling tool searches her project for a way to convert a local server's tools into Claude API tools. The server speaks the Model Context Protocol (MCP), and she finds neither conversion functions nor a client to connect with.

Two additional packages supply them. Anthropic's client-side MCP helpers, which convert between MCP types and Claude API types, live in the separate `Anthropic.Mcp` package. The MCP client itself comes from the official `ModelContextProtocol` package. She adds both:

```bash
dotnet add package Anthropic.Mcp
dotnet add package ModelContextProtocol
```

Her code then connects to the warehouse server with the client from `ModelContextProtocol`. It calls `BetaMcp.ListToolsAsync(mcpClient)` to get Claude API tools and uses them with `client.Beta.Messages.ToolRunner()`, the SDK's tool runner, which handles tool execution automatically.